A venture analyst is trying to explain why an AI search company's sales climbed so steeply, and wonders if letting customers reach many models in one place played a part. For You.com, Anthropic's customer story says it did. Offering all-in-one access to the latest and most powerful large language models (LLMs), including Claude, helped fuel You.com's growth, with revenue soaring by 1000% "since January." That phrase is relative to when the story was written, so the analyst should present it as the story's own time frame. The story says multi-model access "helped fuel" the growth, which names it as a contributing factor. It also describes enterprise customers using customizable AI agents to automate workflows.